A QA tester is drafting a test plan for a Mac app that hosts video consultations for an interior design firm. Joining works on the developer's laptop, and the tester wants to know which rougher situations deserve attention.

The Zoom plugin for Claude attaches two notes to its macOS Session Join Pattern for the Zoom Video SDK. The first reads "Keep media start/stop tied to session callbacks." The second reads "Handle desktop device switching and permission denials cleanly."

Those notes give the tester three checks. One is whether calls such as `videoSDK.videoHelper.startVideo()` and `videoSDK.audioHelper.startAudio()`, along with stopping media, are tied to session callbacks. Another is how the app behaves when a user switches devices on the desktop. The third is how it responds when a permission is denied. The example's short Swift function does not include code for these cases, so the developer has to write that handling.